**Why a permission can be logged as added when the role already had it**

Suppose a request asks to add three permissions to a role-based access control (RBAC) custom role, and the role already holds one of them. The Claude Compliance API activity feed at `GET /v1/compliance/activities` still gets three entries of type `rbac_role_permission_added`, one per requested permission. Removals follow the same rule: each permission a request asks to remove yields a `rbac_role_permission_removed` entry, even if the role already lacked it. Logging by what was requested keeps the audit record complete when a request is retried.